What keeps the other clusters online when a departing cluster's token is revoked on a Claude Enterprise MCP tunnel? The answer depends on how tokens were handed out. If another install of the tunnel stack shares the token, the removal procedure says to keep that token and replace it after the last step. If no other install shares it, an Owner can revoke it and the rest remain connected. This isolation is the reason to give every install its own connect token.